`teach` is a pedagogy posture available in the draft skill of the legal-clinic plugin, in Anthropic's claude-for-legal repository. With this supervisor setting, Claude is told not to produce the work product. It asks the student to draft the document, gives feedback, and poses leading questions when the student is stuck. A model paragraph appears only after two attempts, and only for the section causing the difficulty. Claude is also to track what the student got right and wrong so the supervisor can see progress.